No research on a company profile starts until the user has settled two questions: one slide or a multi-slide deck of 3-4 slides, and which topics deserve emphasis. Those questions make up "Clarify Requirements", the opening stage of a three-step workflow that continues with research and planning and ends with slide-by-slide creation. The workflow belongs to fsi-strip-profile, a skill for Claude in the investment-banking plugin of Anthropic's anthropics/financial-services repository.